Paths on a mounted drive, `/Volumes/USB` being one example, have their own mounted drive prompt in Claude Code. Disabling it through a `settings.json` `env` block won't work, because Claude Code disregards the relevant variable when it arrives that way. The value has to come from the launching environment, such as the shell that runs `claude`. On v2.1.304 or a later release, set `CLAUDE_CODE_DISABLE_MOUNTED_DRIVE_RM_PROMPT` to `1` there, and confirm it in the same shell:

```bash
export CLAUDE_CODE_DISABLE_MOUNTED_DRIVE_RM_PROMPT=1
echo $CLAUDE_CODE_DISABLE_MOUNTED_DRIVE_RM_PROMPT
```